**I figured organization webhooks would keep firing through any key problem, since they're org-level. True?**

No. Organization webhooks (beta) stay available on the Claude API when you use customer-managed encryption keys (CMEK), but they can depend on one specific key: the key on your Default Workspace, which encrypts endpoint names, descriptions, and signing secrets. While Anthropic can't use that key, the organization webhook endpoints that depend on it lose their events. The loss lasts for as long as the key is unusable. If a system of yours acts on those events, treat the availability of the Default Workspace's key as one of its dependencies.